The Mercury plugin listing in the Claude marketplace carries a warning about AI output. It reads: "AI-generated responses and suggested actions may vary and are not guaranteed. Please review outputs before taking action." The warning accompanies a plugin that connects a Mercury account to Claude for analyzing finances, organizing transactions, and setting up payments and transfers for approval in Mercury.